**Plateau in an eval hill-climb**

A plateau is the likely state of a `/claude-api hillclimb` loop when several consecutive rounds have not moved a Claude-powered app's eval score outside noise. It can be disguised: point estimates drift upward and look like progress while their intervals overlap. Before another content round, meaning another edit to the artifact being tuned, the remaining train-split failures should be categorized by root cause. Those causes increasingly include the grader, the harness, the artifact's structure or plain variance, which content edits cannot move.